The Code w/ Claude 2026 Tokyo agenda spread its sessions across a Founder stage, a Builder stage and workshops. The day opened with check-in and breakfast from 08:30 to 09:30 Japan Standard Time, and it finished with a closing reception from 15:45 to 18:00. One workshop on the schedule was "Tool, skill, or subagent? Decomposing an agent that outgrew its prompt," led by Karan Sampath of Anthropic from 14:00 to 14:45.